# Memo: who can see, use and change a Claude Tag Bundle credential

**To:** Platform security
**About:** Credentials managed with the Claude Tag API (beta, header `experimental-claude-tag-2026-10-21`, Claude Enterprise organizations only)

A Bundle credential is a secret for an outside service, stored on a Claude Tag Bundle so that Claude can call that service from Slack. Four parties touch it.

**API callers.** Requests authenticate with an Enterprise Admin API key in `ANTHROPIC_API_KEY`. The `read:claude_tag` scope permits reading, and `write:claude_tag` permits changes. A key with either scope can't pull a secret out, because no response from this API holds one. A `bearer` credential's `auth` comes back with the header named and its value absent:

```json
"auth": {
  "type": "bearer",
  "headers": [{ "name": "Authorization" }]
}
```

**Claude.** Claude Tag doesn't hand Claude the secret. When Claude calls the host over HTTPS, for example with `curl`, Claude Tag allows the request and adds the secret or an access token obtained with it.

**The outside service.** Its responses are read by Claude. A service that echoes the secret back therefore reveals it to Claude.

**People in Slack.** Anyone who can work with Claude where the Bundle is attached can have Claude use the credential. The reach is wide unless narrowed: every HTTP method is available, and every path on the `allowed_hosts` is covered unless path prefixes were sent. A response showing `"path_prefixes": []` describes that unrestricted case.

**Recommendation.** Issue each secret at the service with only the access that Claude needs, and send path prefixes where Claude needs only part of a host.